**`AnthropicAws` and `authToken`**

`AnthropicAws`, a platform client in the Anthropic TypeScript SDK repository anthropics/anthropic-sdk-typescript, takes an `authToken` option. The environment helpers pass that option, and `AnthropicAws` signs instead of sending it. A related rule in the repository's CLAUDE.md applies to platform clients and concerns this option value, which never reads the platform's key variable:

```ts
apiKey: null
```